**Q: If I switch Claude models but send the exact same prompt, I keep my warm cache, don't I?**

You don't. The Claude prompt cache is scoped per model, so what you cached with one model isn't shared with another, even when the prompt text matches.

This matters when you compare models on cost. Per-model scoping is one reason to repeat the cache health check after any model decision. Once the new model is in place, confirm that cache breakpoints are set, that the cached prefix has no dynamic content, and that `cache_read_input_tokens` is nonzero in its responses. Otherwise a cache problem may be mistaken for the new model being more costly.